A product manager learns that a teammate has trouble telling some chart colors apart, and she wants a set of default colors for her Python charts that takes this into account.

The data-visualization skill in the Data Analyst plugin of Anthropic's knowledge-work-plugins repository defines three palettes that it labels colorblind-friendly. The categorical palette is a list of six hex colors, while the sequential and diverging palettes are given as the names `'YlOrRd'` and `'RdBu_r'`.

```python
# Colorblind-friendly palettes
PALETTE_CATEGORICAL = ['#4C72B0', '#DD8452', '#55A868', '#C44E52', '#8172B3', '#937860']
PALETTE_SEQUENTIAL = 'YlOrRd'
PALETTE_DIVERGING = 'RdBu_r'
```

The skill's own patterns show how to draw on them. Its bar chart and histogram both pass `color=PALETTE_CATEGORICAL[0]`, which selects the first color, `'#4C72B0'`.